The fallback model in a hand-written Claude refusal retry applies its normal request validation. A request that first went to `claude-haiku-5-5`, returned `stop_reason: "refusal"`, and is now resent to `claude-sonnet-5-5` is validated by that second model as usual. Check the request's settings before resending so that they fit the model receiving the retry. The Claude Platform guidance titled "Settings to change in your own retry" lists what to check.